After a run of bad parts from one machining center, a process engineer wants to see how the spindle load changed second by second during the cut. He looks through the plant's joined workbook from the claude-for-manufacturing plugin and finds no tab for sensor readings.

The absence is intentional. The contract for the consolidated dataset, which the `data-consolidate` skill emits, says there is no sensor tab and there should not be one. Its tabs hold entities, joined around five anchors: part, production work order, sales order, lot and asset. A spindle-load curve at sub-second resolution is not an entity keyed on an anchor, and folding it in "would produce a workbook nobody can open." The dataset is therefore not authoritative for a high-frequency sensor trace. For that trace, the plugin's `root-cause-capa` skill reads the raw historian export.